**Wrapping a job-ID API in an MCP server**

Many backends, including cloud deployment services, async APIs and work queues, already identify running work by a job ID. A developer putting a Model Context Protocol (MCP) server in front of one can mirror the job's lifetime with a durable handle for the client: hand it out when the job is created, and resolve it once the job finishes. That handle is a task, and the feature providing it is the MCP Tasks extension.